**How to run a market-trends study with the research-agent demo**

The research-agent demo in Anthropic's GitHub repository anthropics/claude-agent-sdk-demos can research the current trends of an industry or domain through its `/market-trends <industry>` slash command.

**Step 1. Start the demo.** Its README gives these commands:

```bash
uv sync
export ANTHROPIC_API_KEY="your-api-key"
uv run python research_agent/agent.py
```

**Step 2. Read the command's definition.** Open `research-agent/.claude/commands/market-trends.md`. The top of the file looks like this:

```markdown
---
description: Research current market trends in a specific industry or domain
argument-hint: "<industry or domain>"
---

Research current market trends in: $ARGUMENTS
```

The frontmatter, meaning the lines between the dashes, supplies a description and a hint about the argument. The prompt's opening line uses `$ARGUMENTS` to stand for the industry or domain you want studied.

**Step 3. Give the command an industry.** For example:

```
/market-trends electric bicycles
```

**Step 4. Know what gets researched.** The prompt directs the agent to spawn researchers along four lines. One covers industry reports and analysis, another news and recent developments, a third expert commentary and predictions, and the last data and statistics.

**Step 5. Check the report against the requested format.** The command asks for an Executive Summary with key trends at a glance, then a Detailed Trend Analysis, then Implications and Recommendations, and finally Sources and Methodology. It also asks that every trend identified be given a "Trend Confidence Score" of High, Medium or Low. According to the README, the demo's Report Writer subagent creates the final PDF report in `files/reports/`.